**Q: List every platform where I can tell Claude how many tokens a whole agent run should take.**

The feature you're describing is task budgets, an advisory token allowance for a full agentic loop. It's in beta through the Messages API on these platforms:

- Claude API
- Claude Platform on AWS
- Claude Models on Google Cloud (Anthropic managed)
- Claude Models on Google Cloud (Google managed)
- Microsoft Foundry (hosted on Anthropic)
- Microsoft Foundry (hosted on Azure)

Check the model as well as the platform, because the supported models vary. The Claude API lists 15 models, the two Google Cloud offerings and Microsoft Foundry hosted on Anthropic list 14, Claude Platform on AWS lists 11, and Microsoft Foundry hosted on Azure lists six. Requests need the `task-budgets-2026-03-13` beta header.